Jonas, a QA engineer, has a freshly ported application and a long list of failing tests. He can't tell which failures the port caused, and some tests reach into the old language's internals.

Step 6 (Match behavior) of the Claude Code Migration Kit picks the judge, the check that decides whether behavior matches, by what the tests touch. Old tests that hit the public surface (CLI, API, exported interface) are the judge. Jonas runs them against the new code, triages every failure by also running it against the old code, labels it regression, inherited or environment, and burns the queue down.

If the tests import source-language internals, the judge is instead the portable parity harness built with `prompts/00b-judge-setup.md` before Step 1. It runs against both old and new code, and the results are diffed.